**The "Output truncated" notice from `truncate_output`**

`truncate_output(output, max_lines=100)` is a Python example that keeps large bash tool results from causing token limit issues on the Claude API. Output of up to `max_lines` lines is returned unchanged. Longer output is cut to `lines[:max_lines]`, rejoined, and followed by an "Output truncated" notice that gives the total line count.

```python
def truncate_output(output, max_lines=100):
    lines = output.split("\n")
    if len(lines) > max_lines:
        truncated = "\n".join(lines[:max_lines])
        return f"{truncated}\n\n... Output truncated ({len(lines)} total lines) ..."
    return output
```